**Seeing and changing your plugins during a Claude Code session**

To see which plugins you have, or to switch one on, switch it off, update it, or remove it without leaving a Claude Code session, use the **Installed** tab of the `/plugin` panel. One route is to enter `/plugin` and then hit the **Tab** key. Another is to type the command for the change you want, which brings up the panel where you make it:

```text
/plugin enable
/plugin disable
/plugin uninstall
```